A real estate agent orders a four-part explainer with one presenter. His worry is that the speaker will sound like a different person after each cut.

The `quickdesign` skill, which guides Claude through the `quickdesign` media CLI, treats that as the expected outcome unless a step is taken: without an audio reference, every segment picks a different voice. A segment is one separately generated clip of the longer video.

The skill's method for voice continuity has three steps. Claude generates Segment 1 first. It then extracts that clip's audio with `ffmpeg -vn -acodec libmp3lame`. Finally, it passes the resulting mp3 as `--reference-audio` to Segments 2 through N, a flag that the default model `seedance-2.0-r2v` supports. For the agent's video, Segments 2, 3 and 4 all receive the mp3 taken from Segment 1.